It is the last day of the month, and a staff accountant has a stack of expenses that have been incurred but not yet invoiced. For each one she needs an amount, evidence behind it and an entry the controller can review.

The `accrual-schedule` skill in the Fund Admin plugin for Claude is built for month-end close and produces the period-end accrual schedule. For every accrual it does three things: it computes the entry, cites the support, and drafts the journal entry (JE). That gives her the figure and the reasoning for it together.

One limit matters for her workflow. The JE from `accrual-schedule` is a draft for controller approval, not a posting. The controller still has to approve each entry, and the skill's draft does not put anything on the books.